A research assistant's builder switched on web searching for one session, and the session was refused before it began. His agent runs under the openshell-policy quickstart in anthropics/claude-quickstarts, where a signed ceiling limits each sandbox's network access. `web_fetch`, `web_search` and MCP servers run on Anthropic's side, outside any sandbox policy, so the ceiling cannot hold them.

The dispatcher, the service that decides each session's policy, reads the agent as that session resolved it, overrides included, and refuses the session if any of these is on. The intended setup is to turn `web_fetch` and `web_search` off and give the agent no MCP servers.

If he needs them anyway, setting `profiles.<name>.outside_routes: true` for the agent's profile accepts them. Doing so also accepts a way out that the ceiling does not govern.